# Replace, patch or clear: choosing what to send when editing a Managed Agents deployment

Fields in the Claude API's beta Update Deployment request (`POST /v1/deployments/{deployment_id}`, Claude Managed Agents) do not all merge in the same way. Start from the goal.

**Adding or deleting one metadata key.** Send only that key, because `metadata` is a patch. A string value upserts the key (creates or overwrites it), and null deletes it. The stored metadata holds at most 16 keys, each up to 64 characters, with values up to 512 characters.

**Adding one resource or vault.** Send the whole list, existing entries included. Both `resources` (GitHub repository, file or memory store resources for sessions, maximum 500) and `vault_ids` (maximum 50) are full replacements.

**Detaching every resource or vault.** Send an empty array or null for that field.

**Changing what sessions start with.** Send the complete `initial_events` list, which replaces the old one and must hold between 1 and 50 events:

```json
{
  "initial_events": [
    {
      "type": "user.message",
      "content": [
        {"type": "text", "text": "Compile yesterday's orders into report.md."}
      ]
    }
  ]
}
```

An empty list is not an option here, since initial events cannot be cleared.

**Changing the timing.** A new cron `schedule` replaces the previous one entirely. Null removes it and makes the deployment manual-only.

**Removing a setting altogether.** This works for `budget`, `description`, `resources`, `schedule` and `vault_ids`. It does not work for `agent`, `environment_id`, `initial_events` or `name`, and null is not accepted for `async_tools`. For those five, either supply a new value or leave the field out.